tournament-bracket-maker is one of the two components of the Tournament Bracket Maker plugin in the Claude marketplace. Its description says to use it when someone organizes a tournament, cup, playoff or game night and wants the bracket, the knockout or elimination draw, or the plan of who plays whom. It is described as covering 2 to 64 teams or players in any sport.